**Q: My app runs on Claude Sonnet 4.6 and never asks for thinking. I saw Claude Sonnet 5.6 is cheaper per token, so is this just a free discount for me?**

Not quite, for three reasons. First, Claude Sonnet 5.6 (`claude-sonnet-5-6`) always has thinking on, even in Messages API requests that don't ask for it. Thinking is the model's reasoning before its answer, and this is the biggest change from `claude-sonnet-4-6`.

Second, some settings return errors on Claude Sonnet 5.6: thinking budgets, sampling parameters (`temperature`, `top_p`, and `top_k`), and forced tool use (a tool choice of `any` or `tool`).

Third, the price per token is lower than on Claude Sonnet 4.6, but the same text produces about 30 percent more tokens on Claude Sonnet 5.6. Include both effects in your cost estimate.